Creating, listing and deleting fax contacts from Claude maps to the tools `create-contact`, `list-contacts` and `delete-contact`. The same three verbs apply to contact groups through `create-contact-group`, `list-contact-groups` and `delete-contact-group`. Together these make six tools, and they appear in the Claude marketplace listing for Fax.Plus, a plugin that brings cloud-based fax to Claude.